**Q: I assumed that every block under `sources.model` on the Claude Tag Slack channel Terraform resource carries some kind of ID. Does `slack_default` have one too?**

No ID is documented for it. In the Anthropic Terraform provider's `anthropic_beta_claude_tag_slack_channel` resource, which represents a Slack channel set up for Claude Tag, the `default` and `slack_default` blocks have no nested attributes listed in the reference documentation. That holds under both `sources.instructions` and `sources.model`. The other four blocks do document contents: `slack_channel` and `slack_parent_channel` have `slack_channel_id`, `slack_workspace` has `slack_workspace_id`, and `slack_grid_channel` has a nested `slack` attribute. For `sources.model.default` or `sources.instructions.slack_default`, there is no documented field beneath the block to reference.